A website framed inside an MCP App view receives no session from Claude, which leaves it to the developer to work out how users will sign in to it. The connector's views can also lose device features such as the camera, and a developer should find out which ones ahead of time. Both checks belong to the preparation for using an embedded site, the term for a website that an MCP App loads in an `<iframe>`.